An advisor with back-to-back appointments has about a minute in the hallway before his next client. He needs the gist, not six pages. The prep document that the `/pre-meeting` skill produces in Anthropic's Claude for Financial Advisors plugin opens with an Executive Summary written for that moment.

The template asks for two or three sentences to be read before walking in. They cover where the household stands, the one or two things that will shape the conversation, and anything already awaiting a decision, such as an open client request or a commitment the advisor made. Two limits apply. The summary makes no suitability call, and it contains nothing that the later parts of the document don't support. The plugin leaves judgment, recommendations and advice to the advisor.